A chess-coaching site wants students to watch the agent's analysis from its opening remark onward. The prototype posts the game, then starts listening, and the commentary sometimes begins several moves in.

The order of calls is the cause. A Claude Managed Agents (beta) event stream carries only events that happen after it opens, so anything emitted between the send and the connection never arrives on it. In the C# SDK, a turn starts in three steps: open the stream through `WithRawResponse`, send the user message, then enumerate.

```csharp
using Anthropic.Models.Beta.Sessions.Events;

var events = client.Beta.Sessions.Events;
using var stream = await events.WithRawResponse.StreamStreaming(session.ID);
await events.Send(session.ID, new()
{
    Events = [new BetaManagedAgentsUserMessageEventParams
    {
        Content = [new BetaManagedAgentsTextBlock { Text = "Review this game move by move" }],
    }],
});
await foreach (var e in stream.Enumerate())
{
    // handle e.Value
}
```

`session` is the session created earlier with `client.Beta.Sessions.Create`.